**Questions and answers: WideSearch, GDPval and SWE-bench Pro in Claude cost measurements**

*What kind of work does each benchmark represent?*
WideSearch (Wong et al., arXiv:2508.07999, 2025) poses broad web-research tasks, and the answer is a many-row table scored for completeness and accuracy. GDPval (OpenAI, 2025) asks for knowledge-work deliverables and scores them against task rubrics. SWE-bench Pro (Scale AI, 2025) tests whether AI agents can solve long-horizon software engineering tasks. Anthropic uses all three in its "Optimizing for cost and intelligence" guide for the Claude Platform.

*How large were Anthropic's runs?*
WideSearch covered 200 problems, each configuration repeated 3 times, on August 1 to 2, 2026. GDPval covered 210 tasks from the released gold set, attempted once each, on August 2, 2026.

*Can I set Anthropic's GDPval score beside a published one?*
Only with care. A Claude model graded Anthropic's run, so the absolute scores may differ from published results.

*What did the research and knowledge-work benchmarks show about effort?*
Effort is a per-request setting that trades cost for intelligence. With Claude Fable 5 on WideSearch and GDPval, and also on DeepWideSearch and BrowseComp, `medium` effort reached the same accuracy as the default at about 70% to 87% of the default's cost. On none of the four did the default produce a measurable gain over `medium`.

*Could a model simply remember SWE-bench Pro answers?*
The benchmark is public, so models can reproduce parts of its tasks from training. Anthropic describes a check for this recall: a model judge found strong signs of it on some problems, and Anthropic recounted its cost and score comparisons on the subset without them.